To keep the same backup models in every Claude Code session, put them in your settings as an array. Model names and aliases are both accepted, and the value `"default"` stands for the default model:

```json
{
  "fallbackModel": ["claude-sonnet-5", "claude-haiku-5-5"]
}
```

For a chain that lasts a single session, pass a comma-separated list at launch, as in `claude --fallback-model sonnet,haiku`. That command-line flag overrides whatever is stored under the `fallbackModel` key.